**Size cap per span on an Anthropic OpenTelemetry export: where is it, and what happens to oversized content?**

The cap is `traces.max_content_bytes` on the Anthropic Terraform provider's `anthropic_beta_telemetry_destination` data source. It is a Number giving the most bytes of content that a single exported span can contain. A value of `null` means that only the API's maximum applies. Content longer than the cap is shortened by the API to that size before the span is delivered. The cap takes effect when the destination's `traces.content_mode` is `content`.

```hcl
data "anthropic_beta_telemetry_destination" "example" {
  destination_id = "tdst_..."
}

output "content_cap" {
  value = data.anthropic_beta_telemetry_destination.example.traces.max_content_bytes
}
```